**Q: Can Email Agent Demo actions change and send mail, or only read it?**

They can do both. In Anthropic's Email Agent Demo, the `ActionContext` passed to an action's handler offers seven direct email operations: `archiveEmail`, `starEmail`, `unstarEmail`, `markAsRead`, `markAsUnread`, `addLabel` and `removeLabel`. Each takes an email ID, and the two label methods also take a label name. Sending goes through `context.sendEmail`, which takes `to`, `subject` and `body`, plus optional `cc`, `bcc` and `replyTo`.

```typescript
await context.archiveEmail(emailId);
await context.addLabel(emailId, "label-name");

const result = await context.sendEmail({
  to: "recipient@example.com",
  subject: "Email subject",
  body: "Email body content",
  cc: "cc@example.com",           // Optional
  bcc: "bcc@example.com",          // Optional
  replyTo: "reply@example.com"     // Optional
});
```